**Q: Whose name goes in the "data processor" field for Claude Models on Google Cloud (Anthropic managed)? I was about to write Google.**

Write Anthropic. On Claude Models on Google Cloud (Anthropic managed), Anthropic is the data processor, and the data retention policy is the same one that applies to the first-party Claude API at `api.anthropic.com`. Zero data retention (ZDR) is available there on request, and HIPAA readiness is available as well.

The cloud provider would be the right entry for the other variant, Claude Models on Google Cloud (Google managed). On that platform, the equivalent controls are described in its own data retention and compliance policies, so confirm which of the two variants you use.